# Briefing: Customer Support Co-Browsing in the Zoom Plugin

**What it is.** The Zoom plugin, a Claude plugin for planning, building and debugging Zoom integrations, lives at `partner-built/zoom-plugin` in the GitHub repository anthropics/knowledge-work-plugins. Among its use-case guides is `skills/general/use-cases/customer-support-cobrowsing.md`, which covers real-time collaborative browsing (co-browsing) between support agents and customers, for resolving issues and helping people complete forms.

**The problem it targets.** According to the guide, customers struggle to describe their issues or to finish complex forms, and the result is long support calls and high frustration.

**The proposed solution.** The guide recommends the Zoom Cobrowse SDK, with which an agent can view and assist in the customer's browser as things happen, subject to privacy controls for sensitive data.

**The three parts.**

- The *customer browser* shows the form or page, shares a PIN and receives assistance.
- The *support agent* views the customer, gives guidance and draws annotations. The agent and the customer browser are kept in sync.
- The *auth server*, which the developer runs, generates JWTs (JSON Web Tokens), logs sessions and tracks agents.

**How sensitive fields stay hidden.** The privacy control in the guide's example is the `piiMask` setting, which names a CSS selector for the inputs to hide from the agent:

```javascript
piiMask: {
  maskType: "custom_input",
  maskCssSelectors: ".pii-mask"
}
```

The example form then puts the `pii-mask` class on its SSN and account number inputs, while the name and email inputs carry no such class:

```html
<input name="ssn" class="pii-mask" placeholder="SSN">
<input name="account" class="pii-mask" placeholder="Account Number">
```